`BetaBrowserRefTarget` is a target type in the browser toolset of Anthropic's beta Messages API. It identifies an element on the page by a reference taken from a prior `read_page` or `find` result, such as "ref_7". Two limits apply: references are scoped to the tab that produced them, and they become stale after navigation or a major re-render. The object has `type: "ref"` and a `ref` string.

```json
{"type": "ref", "ref": "ref_7"}
```